A travel-booking company deletes the CloudFormation stack it had deployed for Claude's Enterprise Frontier Safeguards (EFS) storage. The next morning the operator finds that the Amazon S3 bucket still carries its policy, and suspects that the delete only half finished.

The template is designed to behave this way. Its bucket policy resource declares:

```yaml
RetentionBucketPolicy:
  Type: AWS::S3::BucketPolicy
  DeletionPolicy: RetainExceptOnCreate
  UpdateReplacePolicy: Retain
```

With these settings the policy stays in place when the stack is deleted. The bucket, its lifecycle rules and the KMS key stay too, and retained data remains until the company deletes it. Deleting the stack is how Anthropic's access ends.

The retained policy matters for cleanup. It still holds `NobodyHardDeletesSlabVersions`, which denies `s3:DeleteObjectVersion` under `slab/` and `safeguards-data/slab/`, so an operator who wants an empty bucket removes that statement first.